Twelve engineers at a game studio build playtesting agents, and they all paste the same secret into their scripts. Nobody can tell who made which request, and the lead wants people to use their company logins.

That shared secret is the default on a self-hosted Claude Managed Agents server: it accepts one key, called the server API key. Single sign-on adds a second way in. Each person or service can call the server with a token from the studio's OpenID Connect (OIDC) identity provider, and the server assigns the caller a role from the groups in that token.

Turning this on doesn't retire the old key. The server API key continues to work, as an administrator credential. To set up single sign-on, the studio registers the server in its identity provider, lists the provider under `auth.issuers` in the settings file, and restarts its servers.